**Reply to a feature request: "one command to retire a team from Claude Tag"**

Thanks for the proposal. You asked for a script that winds down a disbanded team's use of Claude Tag in Slack. It would use the Claude Tag API, the beta that our Claude Enterprise organization has access to. Most of your steps fall outside that API.

| Requested step | Scriptable? |
| --- | --- |
| Delete the team's Claude Tag Bundle | No, this is done in claude.ai |
| Adjust the Claude Tag spend limit | No, spend limits are managed in claude.ai |
| Disconnect the team's Slack workspace | No; connecting or disconnecting a workspace or Enterprise Grid stays in claude.ai |
| Reset our Slack defaults | No, use the **Slack** page in Claude Tag settings |
| Change Claude Tag settings | Only the six that the API covers; the rest are changed in claude.ai |

I suggest a short script for any of the six settings, plus a checklist for an administrator.

The retirement will also affect IDs that other jobs have saved. A Bundle target (its ID starts with `btgt_`) names a channel or workspace. Its ID returns `404` once the target is detached, or once that channel or workspace isn't set up in Claude Tag anymore. Pairing the ID with a different Bundle gives `404` as well.

Credentials and domain entries are tied to their Bundle in the same way. If a job swaps a new Bundle ID into the path but keeps the old credential or domain entry ID, the API returns `404`, because the Bundle in the path doesn't hold that item.